A community radio station's Go service drives an agent that assembles playlists and show notes. To estimate what each run used, the developer counts the characters going in and out and divides by a guessed constant.

No estimate is needed with Claude Managed Agents (beta), because the session object carries its own cumulative totals. The field is `usage`, spelled `Usage` in the Go and C# SDKs. It covers four things: token counts, server tool use (counts of server-executed tool requests such as web searches), active time, and the tracked list cost, which prices the session's consumption at public list rates.

Timing matters when you read it. Fetch the session after it goes idle, when its `status` is `"idle"`, to get the latest totals. The Go service can then store the values from `Usage` for each show and retire the character-counting code.